**Q: I've done a few model integrations, so I assume adding Claude to a multi-model product like Base44 was a project of several weeks. Correct?**

Not in this case. Anthropic's Base44 case study says the company integrated Claude via API in just a few hours and immediately slotted it into its multi-model pipeline, the setup that lets Base44 users choose among AI models for app generation. When a user enters a prompt, the system routes the request to Claude for initial app scaffolding, UI design and code generation. Base44, which turns natural language descriptions into functional applications, selected Claude Sonnet as its default model.